`tools`, `mcp_servers` and `skills` are the three array fields on a Claude Managed Agents agent, the persisted configuration created at `/v1/agents`. Each is optional and top-level. `tools` lists the agent toolset, MCP toolsets and custom tools. `mcp_servers` lists connections to MCP servers. `skills` lists skill references and accepts a maximum of 500. An agent that omits all three is still valid as long as it has the required `name` and `model`.